Carla's report says an employee at her US accounting firm has a Claude cap of $50,000 and has spent over $41,000. Both look absurd, and her integer parser choked on the second value.

The Claude Enterprise Admin API (public beta, Enterprise plans with usage credits enabled) returns monetary values as strings in minor units of the organization's billing currency, which means cents for USD. So `"50000"` is 500.00 USD. `period_to_date_spend`, the usage credit a member has accrued since the start of the current period, uses the same format and may have a fractional part, such as `"41280.125"`.

She should parse the strings as decimals, divide by 100 to display dollars, and avoid binary floating-point for large values. In Python:

```python
from decimal import Decimal

Decimal("50000") / 100      # 500 USD
Decimal("41280.125") / 100  # 412.80125 USD
```